Previewing and editing the sections of a migrated design system directly on its page in Claude becomes possible only after Claude has reorganized its files. Until that happens, a design system brought over from standalone Claude Design can still be changed by asking Claude. The person who triggers the reorganization is the design system's own owner, and it is done once per migrated design system: open it, choose Finish the migration, and send the request. If Claude's interface reports that the request was copied, paste it into a conversation and send it. The design systems beta covers Pro, Max, Ultra, Team and Enterprise, not Free.